**How Claude knows when to invoke a custom skill**

Claude determines when a skill is needed based on the user's request, so a skill's author has to state which situations the skill is for. Clear, specific wording gives Claude that signal, and Anthropic sums up the practice as "Be specific." When you write a custom skill for Claude, the place to put this wording is the skill's description field.